# Before you run anything: a handover checklist for a Claude Enterprise MCP tunnel

You have inherited an MCP tunnel in Claude Enterprise and need to know whether it works. The diagnosis itself is short: several log commands, run on each install of the tunnel stack, tell you whether to blame the connection, the certificate or your MCP server. Settle these four items first.

**1. Is it a research preview tunnel?** Open the tunnel's page in claude.ai. Any one of these signs marks research preview: a **Beta** badge, the label **Beta token**, or a missing **Connect tokens** section. For such a tunnel, the checks are valid only on release 3.0.0 or later. If the release is older, follow the upgrade from research preview or contact your Anthropic account team.

**2. How was it deployed?** The defaults below hold unless a step states otherwise.

| Deployment | What the commands assume |
|---|---|
| Helm | `values.yaml` and the name `mcp-tunnel` |
| Docker Compose | You are in the install's deployment directory |
| Argo CD, `kubectl apply`, Kustomize | Helm instructions, wherever the tool lacks its own |

**3. What is the install called?** When it has another name, substitute it for `mcp-tunnel` in all steps and commands for that install, including those in related procedures.

**4. Who will make the test call?** Line up a member of your organization. That person opens their connector settings in claude.ai, finds the connector, signs in through **Connect**, and asks Claude to use one of its tools. Agree on a time together, because you have 2 minutes after the call to search the `mcp-proxy` log, the log of the component that routes requests to your server, for `request completed`.